Product counsel at a company that sells classroom software to school districts is reviewing recent approvals. One lets another service provider receive student records, and he asks which family-facing notice the change should be measured against.

When the configured regulatory footprint lists FERPA, the entry for a school or school service provider, the policy-monitor skill in Anthropic's privacy-legal plugin (in the claude-for-legal repository) compares practice against the annual directory-information / rights notice under 34 C.F.R. § 99.37, in addition to the website privacy policy. It flags three kinds of change that outputs may imply: new categories of disclosure to service providers under the school-official exception, new directory-information elements, and changes that implicate parental-consent flow-through. His approval would be checked for the first of these, since it concerns disclosure to a service provider.